Artifact sharing in Claude works by link. After Claude creates an artifact, such as a company newsletter delivered as an interactive HTML publication, the user can share that link with others. One condition applies: people who are invited need a Claude account. If one of them requests changes, the user can ask Claude to update the artifact.